**For a payroll miss, I assume the variance-analysis skill in Anthropic's finance plugin just splits it into headcount and pay rate. Is that all?**

Those are two of five parts. The skill's headcount/compensation decomposition, used for payroll and people costs, starts from actual minus budget compensation. Two components have formulas, where HC means headcount:

```
Headcount variance    = (Actual HC - Budget HC) x Budget Avg Comp
Rate variance         = (Actual Avg Comp - Budget Avg Comp) x Budget HC
```

The third, mix variance, comes from shifts in level or department mix. Timing variance is the partial-period effect of hiring earlier or later than planned. Attrition impact is the savings from unplanned departures, partially offset by backfill costs. The skill calls for review by qualified financial professionals before reporting.